**Q: I want to tell my agent which tool categories exist, but I thought adding my own system prompt text meant losing the Claude Code prompt. Do I have to pick one?**

You can have both. In the Claude Agent SDK, selecting the `claude_code` preset and supplying `append` adds your text to the preset's prompt; the preset is not replaced. That is the way to list tool categories for tool search, the feature in which the agent discovers and loads tool definitions on demand. In TypeScript:

```typescript
options: {
  systemPrompt: {
    type: "preset",
    preset: "claude_code",
    append: "You can search for tools to interact with Slack, GitHub, and Jira."
  }
}
```

Python uses the same three keys, `type`, `preset` and `append`, in a dictionary passed as `system_prompt` to `ClaudeAgentOptions`.